# Comparing three admin features in the claude.com changelog: Home, the Plugins API and Auto

The claude.com changelog announces several features aimed at the admins of organizations that use Claude. Home, the Plugins API and Auto differ in purpose, in the plans that they cover and in release stage.

| Feature | What it does | Who gets it | Stage |
|---|---|---|---|
| Home | Shows what to do next for the organization on one page | Admins on Team and Enterprise plans | Generally available, rolling out from December 14 |
| Plugins API | Lets admins manage the organization's plugins from their own tools and release pipelines | Claude Enterprise admins | Generally available |
| Auto | Picks the model and effort level for each new chat in the unified Claude experience | Admins at eligible Claude Enterprise organizations can turn it on | Beta |

**Purpose.** Home is a page that an admin reads to see the organization's next steps gathered in one place. The Plugins API is an interface that admins use from their own tooling. Auto is a model router, meaning that it chooses which model and effort level a new chat uses.

**Plans.** Of the three announcements, only the one for Home names the Team plan alongside Enterprise. The Plugins API is announced for Claude Enterprise admins, and Auto carries a further condition, since the Enterprise organization has to be eligible.

**Stage.** The changelog labels both Home and the Plugins API as generally available, while Auto is in beta. For Home, general availability on Team and Enterprise comes with a rollout that starts on December 14.